# Release checklist: removing the API key from a Swift app that calls Claude

Work through this list before shipping an app built on Claude for Foundation Models, the beta Swift package for using Claude through Apple's Foundation Models framework (iOS 27, macOS 27, visionOS 27 or watchOS 27, all in beta).

**1. Choose the shipping credential.** `ClaudeLanguageModel` reads its credential from `auth:`.

- `.apiKey` is for development only, since anyone can extract a key from a shipped app.
- `.proxied` routes requests through a back end that you run.
- `.appAttest` ships without a back end. It relies on App Attest, Apple's service for proving that an installation is a genuine build of your app.

The remaining items apply to `.appAttest`.

**2. Collect the prerequisites.** You need your Apple Developer Team ID and the admin role in your Claude Console organization.

**3. Update the Xcode target.** Add the App Attest capability under Signing & Capabilities.

**4. Register the app.** Open the Claude Console's App integrations page at `platform.claude.com/keys/app-integrations` and click Create app integration. Supply a name, the workspace to bill, the Team ID and between one and 32 bundle IDs.

**5. Put the client ID in the app.** It starts with `clid_` and appears on the integration's Overview tab.

```swift
ClaudeLanguageModel(
  name: .sonnet5,
  auth: .appAttest(clientID: "clid_...")
)
```

**6. Test on real hardware.** App Attest can't run in the Simulator or on hardware that lacks a Secure Enclave. Keep `.apiKey` for Simulator work, and run the `.appAttest` build on a physical device.

**7. Confirm that the release build contains no API key.**